# Decision guide for Claude organization owners: publish, share or provision?

Organizations on Claude have more than one way to get a skill to their members. The right one depends on who should receive it and where it should show up.

**Everyone should have it, and an owner controls it.** Provision the skill centrally. On Team and Enterprise plans, centrally provisioned skills are listed in the "Your organization" tab of the Skills directory, which holds the skills available to the entire organization.

**Members should be able to offer their own skills to everyone.** Allow publishing. Whether people can publish to the directory is governed by the Publishing setting, found in Organization settings > Plugins & skills in the "Policy" tab. Setting it to Open or Requires review lets people publish skills. Skills that colleagues publish to the organization appear in the same "Your organization" tab, alongside the provisioned ones.

**Only particular colleagues need it.** Rely on Skill sharing, a setting separate from Publishing. It lets people pass skills and plugins to specific colleagues without publishing anything to the directory.

Tell recipients where to look, because direct shares bypass the directory entirely. A skill or plugin shared directly by a colleague goes straight to the recipient's skills list, and a shared plugin is listed under "Shared with you" in Customize > Plugins.

| Goal | Mechanism | Where it appears |
|---|---|---|
| Owner distributes to all | Central provisioning | "Your organization" tab |
| Member offers to all | Publishing set to Open or Requires review | "Your organization" tab |
| Member gives to a few | Skill sharing | Recipient's skills list, not the directory |